**`REVIEW-RUN-INCOMPLETE`**

`scheduled_review.py`, the Claude Cookbook's Python Claude Agent SDK repository reviewer, prints `REVIEW-RUN-INCOMPLETE` and exits 1 when a run ends on a terminal error result, most often an exceeded bound. A run limited to `max_turns=1` prints a line beginning:

```
REVIEW-RUN-INCOMPLETE stage=cold subtype=error_max_turns reason=max_turns
```

A bounds failure keeps the session file, and its fix is a config change. With `stage=usage` and exit code 2, the invocation itself is wrong, such as a missing repository argument, so fix the crontab entry. After a session crash, `cost_usd=0.0000` on the line means the cost is unknown rather than zero.